# Who can act on a Smart Report, and which Compliance API activity results

Use this guide to pick the activity type to look for in `GET /v1/compliance/activities`, and to know which roles can be behind it. Three roles matter: the organization admin, the member a report was shared with, and the delegate, who is a member the organization allowed to run reports on a limited scope.

| Action | Activity type | Performed by |
|---|---|---|
| Rename a report | `claude_insights_report_renamed` | Admin, or the delegate who ran it |
| Archive a report | `claude_insights_report_archived` | Admin, or the delegate who ran it |
| Permanently delete an archived report | `claude_insights_report_deleted` | Admin, or the delegate who ran it |
| Change sharing | `claude_insights_report_sharing_updated` | Admin, or the delegate who ran it |
| Submit feedback | `claude_insights_report_feedback_submitted` | Admin, the delegate who ran it, or a member it was shared with |
| Set the attribution setting | `claude_insights_attribution_setting_updated` | Admin |

To learn why a report left the organization's default report list, check for an archive event, since archiving hides it there. Archive and rename events both name the report in `report_id`, a value like "insr_01HX...".

When the question is who gained or lost access, look at sharing events. They cover the organization members who may open the report by link, and whether those members may open the rendering that attributes findings to individual members.

If nobody can open that attributed rendering, look at the attribution setting events. This organization-wide setting allows the rendering, and when it is off no member can open it.

Feedback events show which report was rated and nothing of the feedback itself. Neither the ratings nor the written comment is recorded.